**Asking a follow-up question from a TRES transaction widget**

A user who wants to know how a transaction's contract or protocol works can press the "Explain X ↗" button at the foot of the widget, which makes this call:

```
sendPrompt('How does [ContractName/protocol] work?')
```

The button shares its row with a function badge in yellow (background `#FEF9C3`, text `#854d0e`), the text "via ContractName" and protocol tags. Together these form the footer route card of tres-tx-story, the transaction-analysis skill in the TRES Finance plugin for Claude Code.